**Q: Our codebase has a lot of comments, and honestly I've stopped trusting that they describe what the code does now. Can PR Review Toolkit check that for me, and how would I ask?**

It can. The PR Review Toolkit plugin from the Claude plugin marketplace includes an agent named Comment Analyzer, which verifies documentation accuracy against the actual code. Comment accuracy is its specialty among the six pull request review agents in the plugin. To get this documentation review, ask in plain language with a prompt like:

```
Are my code comments accurate?
```

The plugin's agents activate based on what you request, so a question about whether comments are accurate leads to the documentation review.